The spending widget in a language-tutoring app's admin panel announces that one line of Claude cost came to $41,280. The real figure is far smaller. The widget simply put a dollar sign in front of the value it received.

That value came from `GET /v1/organizations/analytics/cost`, part of the Usage and Cost Analytics API (beta), which expresses money in cents. Both `amount` (cost after discounts, before credits) and `list_amount` (cost at list prices) are decimal strings in cents with six decimal places. The string `"41280.000000"` therefore means $412.80 USD. The fix is to parse the string and divide by 100. For a `row` returned by the Python SDK's `client.beta.organization.analytics.cost.list`:

```python
from decimal import Decimal

dollars = Decimal(row.cost.amount) / 100
print(f"${dollars:.2f}")  # "41280.000000" prints as $412.80
```

The same conversion applies to `row.cost.list_amount`.